The routine registry, routine 4 in Anthropic's oncall-kit, is pasted once and then curated by Claude. It keeps a canvas or pinned note listing the standing work in the channel, updated whenever a routine changes state.

```
@Claude maintain the "Standing work in this channel" canvas (or pinned
note): whenever a routine here is created, edited, promoted from shadow,
or disabled, update the registry — each routine's name, schedule, one-line
purpose, live/shadow status, and last-changed date. End it with: "to
change when/where, edit the routine here; to change how/policy, PR
{{repo}}."
```